One pair of peak token figures covers every model that a developer selects when requesting more capacity on Claude Models on Google Cloud (Anthropic managed). If two chosen models need different **Input** or **Output** tokens per minute, the exception goes into the field that describes the use case. Monthly spend is entered in whole US dollars, such as 2000, approximate numbers are acceptable, and no field can stay blank. These rules govern the Claude Console's **Request higher limits** form.